**A rule that accepts any program**

Both `node --version` and `bash -c 'echo hi' --version` satisfy the same Claude Code Bash permission rule, while `node -v` does not. The rule fixes only the final word and leaves the opening of the command to a wildcard, so it puts no limit on which program runs. A rule meant for version checks thus reaches a `bash -c` invocation as well. It is written `Bash(* --version)`, with the `*` at the start.